**Troubleshooting: missing events and stalled runs in a Ruby Managed Agents session**

These entries cover sessions of Claude Managed Agents driven through `client.beta.sessions` in the Ruby SDK. A session is one run of a stored agent, and its event stream reports what happens during that run.

**Symptom: the early events never show up.** A stream carries only what occurs after it has opened. Code that sends the message first can miss whatever happened in the gap. Reverse the order:

```ruby
stream = client.beta.sessions.events.stream_events(session.id)

client.beta.sessions.events.send_(
  session.id,
  events: [{
    type: "user.message",
    content: [{type: "text", text: "Review the auth module"}]
  }]
)
```

**Symptom: you wrote `send` and it is not the SDK method.** The name is `send_`. The underscore keeps it from shadowing Ruby's `Kernel#send`. It takes the session ID and an `events:` array; a user turn has the type `user.message` and text blocks in `content`.

**Symptom: the run waits at a tool call.** An agent configured with `permission_policy: {type: "auto"}` can pause a call until you approve or refuse it. Check that your stream loop responds to paused calls, which it does by sending a `user.tool_confirmation` event.

**Where to look at the session.** Print its trace address:

```ruby
puts "Trace: https://platform.claude.com/workspaces/default/agents/sessions/#{session.id}"
```

The `default` segment is right only for an API key in the Default workspace. With any other key, substitute your workspace ID.